Oksana administers the Linux workstations at an engineering firm. Management wants the company's code review routine available in Claude Code for every developer, whichever repository they open. Asking forty teams to copy a folder into each project has already failed once.

Claude Code's enterprise managed settings handle this. Administrators deploy skills organization-wide by placing each skill in `.claude/skills/` inside the managed settings directory on each machine. On Linux, an example path is:

```
/etc/claude-code/.claude/skills/
```

Oksana puts the review skill's folder there on every workstation. That path is the Linux example, and the skill has to be placed on each machine. Skills deployed this way are enterprise skills, and they take the highest priority, overriding personal and project skills with the same name.